`ClaudeOrganizationSettingsUpdated` is an activity returned by the Claude Compliance API endpoint `GET /v1/compliance/activities`. It holds an `updates` array, and each element of that array describes one organization setting that changed. An element such as `artifact_connectors_enabled` or `claude_meetings_enabled` has a `type` string naming the setting, plus `current_value` and `previous_value`. Both value fields are optional, and for these entries each one is a boolean or null.

```json
{
  "type": "claude_meetings_enabled",
  "current_value": true,
  "previous_value": false
}
```